One hosting option of Claude in Microsoft Foundry splits storage according to what the data contains. Records with no prompts or completions in them, such as usage and billing data, identifiers, and safety classifier scores, count as operational data and sit on Anthropic's systems outside Azure. Prompt and completion processing happens on Azure infrastructure, and retained content stays there, including anything flagged by Anthropic's safety systems for Anthropic's review. This arrangement, in which Anthropic operates the service throughout, is the Hosted on Azure option.